**Repository scan-setting changes in the Claude Compliance API activity feed**

The Claude Compliance API lists an organization's activities at GET `/v1/compliance/activities`. Each activity has a `type`, and each type returns its own additional fields. One group of types follows Claude Security scan projects and the repositories inside them. In these activities a repository is identified as an asset, with an asset ID such as "asst_...".

When a repository's scan settings change in a scan project, for example its branch or its directories, the feed records `claude_security_scan_project_asset_updated`. The object is named `ClaudeSecurityScanProjectAssetUpdated`. Four fields are required: `actor`, `asset_id`, `scan_project_id` and `workspace_id`. The `scan_project_id` value points to the project that the repository belongs to and looks like "spj_...".

The optional array `updated_fields` names the settings whose value changed. Examples are "branch", "base_paths" for the directories that are scanned, and "exclude_paths" for the directories that are left out. An activity can arrive with an empty list, so the activity does not always name a setting.

The field `access_via` is optional and nullable. When it holds a value on this activity, the value is one of six strings: "member", "organization_admin", "organization_capability", "organization_share", "owner" or "unspecified".

An activity for a change to scanned and excluded directories has this shape, with the `actor` object omitted and IDs abbreviated:

```json
{
  "type": "claude_security_scan_project_asset_updated",
  "asset_id": "asst_...",
  "scan_project_id": "spj_...",
  "access_via": "member",
  "workspace_id": "wrkspc_...",
  "updated_fields": ["base_paths", "exclude_paths"]
}
```

Adding or removing a repository is recorded under separate types, `claude_security_scan_project_asset_added` and `claude_security_scan_project_asset_removed`.